`pending` and `rejected` are the values that `programs.cyber.status` takes in a Claude API user profile when nothing in its Cyber Verification Program standing is `active`. `pending` means an application or enrollment is under review, or that what Anthropic approved does not yet apply to this profile. `rejected` means the profile is outside the program with nothing awaited: Anthropic declined, or withdrew an earlier approval. Retrieve the profile for the full answer, since list and update responses can show a non-`active` status for an active profile. `programs` is absent under `user-profiles-2026-09-04` and earlier beta headers.